**When I'm working out whether my Claude Code status line fits, an emoji is one character, so one column, right?**

Count it as two. When you measure a line of your Claude Code status line output, an emoji such as 📁 takes two columns. Treating it as one leaves your total a column short for each emoji.

The measurement matters because a line needs to be at least four columns narrower than the terminal to avoid being cut off with `…`. Claude Code supplies the terminal width in the `COLUMNS` environment variable. In an 80-column terminal with no `padding` set, the limit is 76 columns, and a single 📁 uses two of them, leaving 74 for the rest of the line.